When a law student asks Claude "what's on the exam", says "predict the exam" or "analyze past exams", or simply hands over old exam papers, those are the cues for one particular skill in Anthropic's claude-for-legal repository. The skill meant for these moments is exam-forecast, in the law-student plugin, which studies a professor's earlier exams for patterns and forecasts likely emphases for the upcoming one.